**Q: We trusted a customer's issuer, and now agents they never mentioned are getting tokens for our MCP server. What did we miss?**

You missed the caller check. In Claude Managed Agents, a customer issuer URL identifies a whole organization. If your authorization server checks only the issuer on a workload authorization grant (the beta, by-request JWT that identifies an agent), every agent in that organization can get access.

Apply the customer's policy to the calling agent before issuing a token. The customer should be able to choose the policy through controls you provide: one policy covering all their agents, or access narrowed by the `workspace` or `agent_id` claim. A customer could, for example, allow only the agents in workspace `wrkspc_01JwQvzr7rXLA5AGx3HKfFUJ`.